**Threshold compaction, on-demand compaction, context editing: which of these can trip the thinking prefix check?**

Only on-demand compaction needs attention. On Claude models with preserved thinking, such as Claude Sonnet 5.6, the prefix check verifies that the content before each thinking block (`system`, `tools`, earlier messages) is unchanged. It compares what you sent, not what Claude read. Context editing and compaction at a token threshold alter only what Claude reads, so they never count as a change. On-demand compaction doesn't share that guarantee: it has its own conditions for kept thinking to stay valid. Trimming or summarizing older turns in your own code is another matter, since that changes the messages you send.